Before approving extra processing for the team's report search, an analyst named Omar asks what Claude would actually add to each passage, since the passages already contain their own content.

With contextual retrieval, a technique in Claude Academy's "Claude with Amazon Bedrock" course, Claude sees each chunk (passage) alongside its document and writes context about structure and relationships. That can cover which section the chunk belongs to, what comes before and after it, what the overall report covers, or that an incident ID in the chunk is also mentioned in another section. Claude might write: "Section 2 of an Annual Interdisciplinary Research Review, detailing software engineering efforts to resolve stability issues in Project Phoenix. It follows the Methodology section and precedes Financial Analysis, forming part of a comprehensive report that covers ten research domains across the organization." The snippet is stored together with the chunk.